Classification techniques from the Claude Cookbook carry over to content moderation on the Claude API. The Cookbook's classification recipe outlines techniques that a developer can apply to determine the accuracy of a Claude-based moderation system. They transfer because moderation is itself a classification problem: each piece of user content is assigned to a class, such as "violation" or "no violation".